An ML researcher labels each point on her model-comparison chart with its settings, and the labels pile up into an unreadable smear. Anthropic's eval-audit-and-sweep skill, from the "Picking the Right Model" Code with Claude workshop, handles this by encoding every dimension of the sweep grid as a visual channel instead of text:

- Colour shows the model, one colour per family.
- Line style shows extended thinking: solid for off, dashed for on.
- Marker size shows effort: small, medium and large for low, medium and high.

The example skeleton, to be adapted rather than copied, sets these up as:

```python
LINESTYLE = {"off": "-", "on": "--"}
EFFORT_SIZE = {"low": 7, "medium": 11, "high": 16}
```

The skill avoids text labels on points because, in practice, several cells (model-and-parameter combinations) land on top of each other on at least one axis and the text ends up colliding.